# Decision guide: when to leave `build-zoom-rest-api-app` for a related Zoom skill

`build-zoom-rest-api-app` is the Zoom REST API reference skill in the partner-built Zoom plugin, found in anthropics/knowledge-work-plugins. Knowing its scope helps you decide whether to stay in it or switch to a neighboring skill.

**Check the API versions first.** The skill states that it is based on Zoom REST API v2, labeled current, and GraphQL v3, labeled beta. GraphQL is the alternative query API, and the skill places it at `/v3/graphql` rather than under `/v2/`.

**Then match your task to one of four related skills:**

- If you are implementing OAuth flows or managing tokens, use `zoom-oauth`.
- If you need deep webhook implementation detail or the catalog of events, use `zoom-webhooks`.
- If you want events streamed over a WebSocket connection, use `zoom-websockets`.
- If you are looking for patterns that span Zoom products, or for community repos, use `zoom-general`.

**Webhooks are covered in two places.** The REST API skill has its own answer to the complaint "Webhooks not arriving": CRC validation is required, and the Webhook Server example at `examples/webhook-server.md` is the file to read. That example covers CRC validation and the signature check. Start there when events fail to show up, and move on to `zoom-webhooks` once the question turns to comprehensive webhook documentation or to which events exist.